Customers of an aquarium-maintenance service click "Save water report" and end up with a description of the report instead of the report. The backend takes the file's ID, requests `GET /v1/files/{id}`, and forwards whatever comes back.

That endpoint is doing its job. The Files API for Claude Managed Agents keeps information about a file apart from the file's content. `GET /v1/files/{id}` answers with metadata, while the file itself lives one segment deeper, at `GET /v1/files/{id}/content`.

In the TypeScript SDK's beta namespace, the two requests have separate methods:

```ts
const metadata = await client.beta.files.retrieveMetadata(id);  // GET /v1/files/{id}
const response = await client.beta.files.download(id);          // GET /v1/files/{id}/content
```

The save button needs `download`, which returns a `Response`. `retrieveMetadata` remains the right call wherever the app wants details about the report without fetching its content.